A backend engineer building long-running data agents has spent a weekend sketching a change to the Model Context Protocol (MCP). His plan is to polish the write-up alone and submit it cold. The MCP roadmap, last updated 2026-11-16, recommends a different order for a Specification Enhancement Proposal (SEP), the document that proposes a protocol change.

First, identify which roadmap priority area the idea belongs to; work that runs for minutes, for example, falls under Agentic Messaging Primitives. Second, raise the idea with the relevant Working Group. Third, bring that group's support along with the proposal. SEPs that have a Working Group behind them and a clear line to the roadmap move fastest, because proposals inside the priority areas get expedited review. The SEP guidelines describe the full process.